# Reading a browser transcript backwards

When you debug an agent built on the beta browser toolset in Anthropic's Python or TypeScript SDK, you often start from the `tool_result` content that Claude received. Each shape points to something that your driver (the class that operates the browser) did.

| What Claude received | What happened in the driver |
| --- | --- |
| One image block | `screenshot` or `zoom` succeeded. |
| Text in the form `Navigated to {url} — {title} (HTTP {status})` | `navigate` succeeded. |
| `(empty)` | A string member, such as `get_page_text`, returned an empty string. A non-empty string appears as returned. |
| `Clicked.` or a similar short confirmation | An action member finished. If it returned a line, that line follows in its own text block. |
| Nothing but a `browser_state` block | `new_tab`, `switch_tab`, `list_tabs` or `close_tab` succeeded. |
| An error reading `ClassName: message` (TypeScript: `Error: message`) | A member let an exception escape that was neither `ToolError` nor `ToolsetUsageError`. |

The `browser_state` block, which the SDK builds from the driver's state report, closes every successful result. An error result has none, so a missing block there is normal.

Two kinds of text sit outside that block. A line about refused navigations means that the driver reported at least one `BetaNavigationRefused`. It's a single line however many were refused, and it names no URL. Lines about dialogs come from `BetaDialogDismissed` entries: the first three get a line each, and the remainder are only counted.

The `ClassName: message` row marks something to fix. The run went on, but Claude read raw exception text, with any local paths left in. Catch that exception in the member and raise `ToolError` (throw it in TypeScript) with wording you chose. A dismissed dialog's message keeps its local paths too.